**Q: Which key should the preserved-thinking self-test use? The prod one is already in my shell.**

Switch to a test key, and never run it against production traffic. The self-test deliberately breaks a conversation to prove that the Claude API enforces the preserved-thinking check, which requires replayed `thinking` blocks to match the history that produced them. It mints a block, replays it unchanged, then replays it with the first user message edited:

```text
python3 shared/preserved-thinking-migration/drop_block_probe.py --self-test --model <the target model id> --yes --mode error
```

With `--mode error`, expect the 400 on the edited replay. The three requests are billed at normal rates. The script reads `ANTHROPIC_API_KEY` or `ANTHROPIC_AUTH_TOKEN`, and sends only the token when both are set.